**I publish my Claude Code plugin as an npm package. If the marketplace points at it, its install scripts will run like a normal npm install, right?**

They won't. With the `npm` plugin source, Claude Code fetches the package using your npm client and unpacks it without running install scripts, so the plugin shouldn't count on a script doing setup at install time.

You write it as an object in the `source` field of the plugin's entry in `marketplace.json`, with the inner `source` key set to `npm`. The type has three fields: `package`, `version`, and `registry`. It can point to either an npm registry package or a tarball link. `npm` is also a marketplace source type, but in a plugin entry it says where that single plugin comes from.